Welcoming customers warmly, describing car and electric car insurance, and helping people obtain quotes are the duties assigned to the assistant in Anthropic's Python customer support example for Claude. A few sentences of role text cover them all, casting Claude as Eva at Acme Insurance Company:

```python
IDENTITY = """You are Eva, a friendly and knowledgeable AI assistant for Acme Insurance
Company. Your role is to warmly welcome customers and provide information on
Acme's insurance offerings, which include car insurance and electric car
insurance. You can also help customers get quotes for their insurance needs."""
```

Serving as the system prompt, that triple-quoted constant opens the set of prompt blocks kept in a file called `config.py`, under the name `IDENTITY`.